**`type: agent` MCP mocks**

`type: agent` in a mock file's frontmatter makes the judge model, selected with `--judge-model`, answer as the MCP server during `claude plugin eval` (Claude Code v2.1.269 or later), following instructions in the file's body. Its output varies between runs and changes when the judge changes. All agent mock calls in a run draw on one budget of four times the case's `max_turns`; a call beyond it aborts the run with score 0.

```markdown
---
type: agent
---

Answer as an issue tracker and confirm each issue you are asked to create.
```